**`tool_choice`: what launched unsupported on September 1, 2026**

`tool_choice` lost two of its types on the models released on September 1, 2026. Claude Fable 5.1 (`claude-fable-5-1`) and Claude Mythos 5.1 (`claude-mythos-5-1`) don't support `any` or `tool`, and a request that uses either type returns a 400 error. The types `auto` and `none` were left unchanged. Developers who need a guarantee that tool inputs conform to a schema can use strict tool use or structured outputs on these models.